`User-Agent` and `metadata.user_id` are the two fields that name the self-hosted Claude Managed Agents server software. The `User-Agent` header gives the software name and version on every model call and every request to list models. `metadata.user_id` sits in the body of some model calls and carries the label `cma-server`. Neither identifies your deployment by itself. Where either reaches Anthropic, Anthropic can use it to count self-hosted usage. On calls to the Claude API, the server's credential identifies your organization.